**Which Claude models need a manual thinking budget**

Setting a token budget by hand is how a developer on Amazon Bedrock turns on extended thinking when the model lacks adaptive thinking. The Python configuration looks like this, where `thinking_budget` is the number of tokens allowed for reasoning:

```python
additional_model_fields["thinking"] = {
    "type": "enabled",
    "budget_tokens": thinking_budget
}
```

The models that need this form are Claude Haiku 4.5, Claude Sonnet 4.5 and Claude Opus 4.5, along with earlier models. Claude Opus 4.7 and later models reject it with a 400 error.